**`/brief daily` in the legal plugin: what is it, and where does it look?**

It is the daily brief mode of the `/brief` skill in Anthropic's legal plugin (GitHub repository anthropics/knowledge-work-plugins). The mode produces a morning summary of everything a legal team member needs to know to start the day.

Five kinds of source are checked for legal-relevant items: email, calendar, chat, the CLM (contract lifecycle management system) and the CRM (customer relationship management system). Each is scanned only if it is connected. A source that was not connected, or that returned errors, is listed in the brief under the heading Sources Not Available.